**Q: My problem has a recurrence that squares itself at every step. How does the math-olympiad skill handle terms like that when it's allowed to compute?**

It avoids computing them exactly. Anthropic's math-olympiad skill allows bounded computation in deep mode, its untimed fallback agent, and warns never to compute doubly-exponential objects exactly. Its example is problem A6's recurrence b_{n+1}=2b_n²+b_n+1, where the skill says b_99 has about 10^{2^98} digits. It offers three alternatives. One is to work in ℤ/2^m, that is, modulo a power of 2. Another is to track only the valuation v_p(·), the exponent of a prime p in the term. The third is to prove the recursion modulo the quantity you care about.